When Claude links a small business owner's tools to its workflows, some of the mistakes it could make are security problems, and the owner will not be watching for any of them. Anthropic collects these failure modes, such as pasted passwords and excessive access, in a reference file named gotchas.md. That file is part of the build-connector skill, one of the skills in the Small Business plugin published in the anthropics/knowledge-work-plugins repository on GitHub.